Writing `N/total` beside a score marks it as a mid-run figure in the `/claude-api hillclimb` loop, which improves a Claude-powered app by running a fixed eval round after round. N is the number of cases that have landed and total is the size of the run. The label exists for the exception, when a report cannot wait. The normal rule is to hold a round's score until all cases are in, since the sign seen in a partial read can flip once the batch finishes.